**Briefing: Google Search Console by Markifact**

*What it is.* Google Search Console by Markifact is a plugin listed in the Claude marketplace. Its developer is Markifact, and its stated purpose is to track rankings, clicks and indexing in Claude. The marketplace files it under three categories: Marketing, APIs and Websites.

*What Markifact's listing says it does.* The listing describes the plugin's integration as Markifact's Google Search Console MCP (MCP stands for Model Context Protocol) and credits it with three kinds of work:

- It pulls queries, pages, clicks and positions, and this data includes AI Overviews and AI Mode results.
- It inspects URLs for indexing issues.
- It manages sitemaps.

The listing also makes a commitment about control: "Every change waits for your approval."

*Developer tier.* The plugin holds the Verified developer tier in the Claude marketplace. A plugin marked Verified comes from a developer whose identity Anthropic has verified, so the label is a statement about who Markifact is.

*What is in the package.* Three items are included. The first is a connector named Markifact, which connects to api.markifact.com. The other two are components, one named getting-started and one named google-search-console.

| Item | Detail |
|---|---|
| Maker | Markifact |
| Developer tier | Verified |
| Categories | Marketing, APIs, Websites |
| Connector | Markifact, connecting to api.markifact.com |
| Components | getting-started, google-search-console |